The team behind a Claude-powered legal-memo summarizer rewrote its prompt and hopes quality will rise by about two points. During a small trial, a developer notices that running the same unchanged prompt twice gives scores several points apart. The plan is still to run the full test set and see which prompt wins.

Before paying for that run, the team should do one comparison. The small trial is the eval's pilot, a run on a handful of inputs. The variation it shows when nothing has changed is its noise floor. That figure goes right next to the size of the change the eval is meant to detect.

Here the hoped-for gain of two points is smaller than the variation already seen, so an apparent win could be chance. This comparison is one of the minimum audit checks before the first paid call of a Claude eval.